**Line-by-line reading: asking Claude Haiku 4.5 to plan a garden bed with a thinking budget**

The Python script below uses extended thinking, a deprecated mode of the Claude Messages API in which each request carries a token budget for reasoning.

```python
import anthropic

client = anthropic.Anthropic()

response = client.messages.create(
    model="claude-haiku-4-5",
    max_tokens=16000,
    thinking={"type": "enabled", "budget_tokens": 10000},
    messages=[{"role": "user", "content": "My bed is 4 m by 1.2 m. How many tomato plants fit at 60 cm spacing?"}],
)

for block in response.content:
    match block.type:
        case "thinking":
            print(f"Thinking: {block.thinking}\n")
        case "text":
            print(f"Answer: {block.text}")
```

**The `thinking` argument.** The type `"enabled"` switches extended thinking on, and `budget_tokens` supplies the budget. A valid budget is at least 1,024 tokens and smaller than `max_tokens`. Here 10,000 sits under 16,000, so the answer has space.

**The `max_tokens` argument.** This is the one hard limit in the call. The 10,000 figure is a target rather than a cap, and Claude Haiku 4.5 may finish reasoning long before it gets there.

**The prompt.** The tomato question is easy arithmetic, yet Claude Haiku 4.5 still thinks before answering. With extended thinking on, thinking opens every assistant turn, whatever the difficulty of the request.

**The loop.** `response.content` holds blocks, and `match block.type` sorts them. A `"thinking"` block is read through `block.thinking`, and a `"text"` block through `block.text`. Extended thinking is a special case of Claude's thinking feature, so thinking blocks, summaries, signatures and billing all work as they do for any other thinking.

On a model that accepts adaptive thinking, use that mode instead. Claude 4.7 and later models reject this `thinking` value with a 400 error.